**Q: My understanding is that Anthropic committed to keeping up its work on MCP as an open standard when the 2026-07-28 spec came out. Do I have that right?**

You do. On July 28, 2026, Anthropic said it would continue investing in the Model Context Protocol (MCP) as an open standard alongside the community, and in the Claude features that make MCP more accessible and effective in production. It also stated what it expected from the release: the stateless core, standardized extensions and hardened auth in MCP 2026-07-28 would help developers bring more applications to Claude, with a lower-friction, more consistent end-user experience. Both were forward-looking statements made on the day the spec went live.